**When the server container can't start the Claude Managed Agents binaries**

If the server container of a self-hosted Claude Managed Agents Compose stack is unable to start its binaries, check how the release archive was unpacked. The container depends on the binaries being executable by other users, and extraction under a umask stricter than `022` removes that permission. The remedy is a fresh extraction, ending in the `compose` directory, after the umask has been changed to `022`:

```bash
umask 022
tar -xzf <archive>.tar.gz && cd <archive>/compose
```

Here `<archive>` stands for the file name minus `.tar.gz`.